**Design note: latency metrics for two Claude products**

Our team maintains a voice assistant and a research agent on the Claude API. They share a timing harness, yet each needs its own headline number. This note records the choices we will give the `/claude-api latency-optimize` workflow, which organizes its work around four restrictions: allowed cost increase per task, allowed quality drop, the latency metric, and the percentile of requests.

**Voice assistant.** The metric is time to first output, abbreviated TTFT and also called time to first visible output. In general its clock stops when the first text or tool call appears, after any thinking, and it suits cases where someone watches a response stream. For a voice turn we stop the clock only at the first text. A turn that opens with a tool call has produced no speech yet, so the listener is still waiting. A streaming chat would use the same metric with the general definition.

**Research agent.** Users submit a question and want the completed report, so the time for the whole task is what counts. We track time to last token, TTLT, which runs until the full task is done. All model calls and all tool runs fall inside it, so a slow tool affects this number as directly as a slow model call.

**Percentile.** The choices are p50, the middle request with half faster and half slower; p90, the slowest tenth; and p99, the slowest hundredth. We will pick one per product and state it next to the metric in every report.